After a refactor of its HTTP client, a dog-training chat service on Claude Opus 5.5 fails whenever a conversation shifts to lighter answers. The Claude API returns a 400: `messages.6.output_config: Extra inputs are not permitted`.

The failing entry is a per-message effort change, meaning an empty `system` message with a level in `output_config.effort`. The feature is in beta, and this error means that the `mid-conversation-output-config-2026-07-01` beta header was not sent. The number in the error, `N` in `messages.N.output_config`, is the index of that `system` message in `messages`, here 6. Restoring the header fixes the request.

A deployment that uses the Amazon Bedrock InvokeModel API (`bedrock-runtime`) passes the value differently. It belongs in the request body's `anthropic_beta` array instead of the header:

```json
"anthropic_beta": ["mid-conversation-output-config-2026-07-01"]
```